**Security principles that hold across three hosting arrangements**

Whether Anthropic hosts the entire service, a customer hosts only the sandbox (where agent code executes), or a customer hosts all of it, the same four principles apply, according to Anthropic. A full record is left by every session. Access to the network can be restricted. Credentials are kept outside the sandbox. The "brain," the harness that calls Claude, is split from the "hands," the sandbox. These four principles are the security design of Claude Managed Agents.